**Q: We run Claude Managed Agents on self-hosted sandboxes. I figured the memory store directory is a live mount there too. Is that right?**

No, self-hosted sandboxes handle it differently. A memory store (beta) is the collection of text documents that lets an agent keep information across sessions. In a self-hosted sandbox, the directory the agent sees is a copy. Your environment worker downloads every attached store into the sandbox before any of the agent's tools run, and it then keeps that copy synchronized with the store.

Platform matters as well: on Claude Platform on AWS and on Claude Models on Google Cloud (Anthropic managed), sessions on self-hosted environments can't use memory stores at all.